**Where a Claude Code dev container runs and which editors connect**

A dev container for Claude Code is a Docker container. It can run on your own machine or on a cloud host such as GitHub Codespaces. You reach it through an editor that supports the Dev Containers spec, and examples of those are VS Code, GitHub Codespaces, a JetBrains IDE and Cursor. An editor with no dev container support falls outside this workflow; plain Vim is one such editor.